Two surprises can follow an attempt to shut someone out of a Claude Enterprise organization that requires single sign-on. In the first, the person can no longer sign in yet still appears among the members, which is the normal result of disabling them in the identity provider. In the second, a person who was removed shows up as a member again after their next sign-in. That return is possible when their identity provider account was left active, and the mechanism behind it is automatic provisioning.